**Q: Weird one. My Jira calls work fine against our Atlassian site, but every single Confluence call to the same host comes back 404. What am I missing?**

Check whether your base URL includes `/wiki`. The Confluence Cloud REST API lives under the `/wiki` prefix and not at the site root, and the confluence-api skill's reference in Anthropic's claude-tag-plugins repository warns that a missing `/wiki` gives 404s on every call.

Jira on the same site is different: it sits at the root, with paths like `/rest/api/3/...` and no `/wiki`. A base URL that works for Jira therefore fails for Confluence. Point Confluence requests at a base like this:

```
https://your-domain.atlassian.net/wiki
```

Under that base, v2 is at `/api/v2/` and v1 is at `/rest/api/`.